**Q: Surely the API's reply is where I find history edits that invalidate Claude's thinking blocks. Why would I compare my own requests?**

The comparison reads only what your harness sent, so it works whatever shape the response takes. For preserved thinking on models such as Claude Fable 5.2 and Opus 5.5+, detect breaks by running `prefix_diff.py`, a script that diffs consecutive requests, then use the response to confirm and explain. Three surfaces do that, most reliable first:

1. `input_transformations` in the response body, which is the contract and needs the beta header `thinking-binding-controls-2026-08-01`.
2. The `anthropic-thinking-prefix-mismatch` diagnosis header, which is unpublished and appears only on some responses.
3. The 400 text returned when `prefix_mismatch_behavior` is `"error"`.